**Setting up cost allocation: where do review charges originate?**

*Hey, first time doing chargebacks for our platform team. We've turned on risk detection for self-hosted Claude Managed Agents and I need to map its cost to a vendor. Which one ends up charging us?*

Map it to the inference provider that your server uses. When risk detection reviews a session in self-hosted Claude Managed Agents, it calls Claude Haiku 5.5, and that call travels through your server's inference provider. The provider then bills you for those calls. For a reference point on rates, Model pricing lists what Claude Haiku 5.5 costs on the Claude API. Administrators can also see the cost of the last completed check on the **Risk detection** page.